Glean, a context platform for enterprise AI powered by Claude, is available to buy through the Claude Marketplace. An organization that has an existing Anthropic commitment can apply that commitment to the purchase. The listing offers a "Request to buy" option and invites organizations to contact the team to find the right path for them.